A Claude Design prototype made outside Claude Code, for example in a conversation on the web or in the desktop app, reaches an engineer through its link. First give the engineer edit access to the design with Share. The engineer then works in Claude Code inside the repository, pastes the design's link and asks Claude to implement it.